Ben, a student building a web app, allowed `Edit(src/*)` in Claude Code. From shell habits he expected it to cover only the files sitting directly in `src`. Then Claude changed `src/deep/a.ts` with no prompt.

Claude Code's `Read` and `Edit` rules use gitignore patterns. In these, `*` matches within a single path segment and can appear at any position in the pattern, while `**` matches across directories. One more rule explains what Ben saw: a pattern that matches a directory also matches the files under it. The `*` in `src/*` matched the directory `src/deep/`, and that match extended to `src/deep/a.ts`.

```json
{
  "permissions": {
    "allow": ["Edit(src/*)"]
  }
}
```

Ben should read this rule as approving edits in subdirectories of `src` as well as its top-level files.